**Q: A member says a feature is missing, and I can't tell which level caused it. How do I see what one person actually gets in Claude for Government?**

Select **Compare config across levels** on the Config page (**Settings > Config** in the admin portal). It opens a table with every setting side by side across the full chain: the Anthropic default, the tenant, tenant-wide group settings, the organization, and organization group settings. Type the member's name into the search box above the table to see which settings apply to that person. Then select the row for the setting in question, and it shows how the final value was reached.